Publishing a plugin straight from a release job, switching members to a different version, limiting who may use a plugin, pulling its files for inspection, listing everything the organization has, and testing a Git marketplace ahead of connection are all tasks that can be automated. The tool for them is the Plugins API. Before building on it, confirm the organization type: only Claude Enterprise organizations qualify. An organization with HIPAA readiness enabled is excluded, and so is any Claude Platform (Claude Console) organization.